**How to create a US-pinned agent and verify it (Claude Managed Agents, Python SDK)**

**Step 1: install the SDK.** The typed `inference_geo` field needs `anthropic>=0.121.0`. It uses the standard Managed Agents beta header, `managed-agents-2026-04-01`.

```python
# pip install -U "anthropic>=0.121.0"
import anthropic

BETAS = ["managed-agents-2026-04-01"]
MODEL = "claude-sonnet-5-5"
client = anthropic.Anthropic()
```

**Step 2: set the pin.** Put `inference_geo` inside the `model` config, where `effort` and `speed` also live. It selects the geography that serves the agent's model requests and accepts two values, `"global"` and `"us"`.

```python
researcher = client.beta.agents.create(
    name="us_records_analyst",
    model={"id": MODEL, "inference_geo": "us"},
    system="You answer questions about the records you are given, concisely.",
    tools=[{"type": "agent_toolset_20260401"}],
    betas=BETAS,
)
print(researcher.model.inference_geo)
```

The save succeeds only if the workspace permits the geography. The value must appear in the workspace's `allowed_inference_geos` list unless that field is the literal `"unrestricted"`. Any other value returns a 400 at save.

**Step 3: start a session and read the pin back.** A session needs an environment, so create one first.

```python
env = client.beta.environments.create(
    name="residency-demo",
    config={"type": "anthropic_cloud", "networking": {"type": "unrestricted"}},
    betas=BETAS,
)
session = client.beta.sessions.create(
    agent=researcher.id,
    environment_id=env.id,
    title="Records question, US-pinned",
    betas=BETAS,
)
print("session pin:", session.agent.model.inference_geo)
```

The last line works as a check because a session takes a snapshot of the agent's config when it is created. A value of `us` on `session.agent.model.inference_geo` shows that this session's turns are bound to US inference, whatever the workspace's `default_inference_geo` happens to be today.